**For redeploys I just kill my Python `EnvironmentWorker` process for self-hosted Claude Managed Agents. Any harm in that?**

Cancel the `worker.run()` task instead. Cancellation gives the worker (a beta feature) a chance to stop the work item it has in flight and to upload changed memory files before exiting.

Route `SIGINT` and `SIGTERM` to `task.cancel`, then await the task while suppressing `asyncio.CancelledError`:

```python
import asyncio
import contextlib
import signal
from anthropic.lib.environments import EnvironmentWorker


async def serve(worker: EnvironmentWorker) -> None:
    task = asyncio.create_task(worker.run())
    loop = asyncio.get_running_loop()
    for signum in (signal.SIGINT, signal.SIGTERM):
        loop.add_signal_handler(signum, task.cancel)
    with contextlib.suppress(asyncio.CancelledError):
        await task
```

Have your deploy tooling send one of those two signals, so the handler triggers the cancellation.